**Claude Code won't start in my container. What are `bypass_root` and `sandbox_required_unavailable`?**

*I'm moving a TypeScript Agent SDK app into a container and ran into both of these.*

They are values of `startup_failure_reason`, the result field (Agent SDK v0.3.274 or later) that says why Claude Code refused to start.

`bypass_root` means bypass permissions mode was requested while running as root. That combination is what stopped the session.

`sandbox_required_unavailable` means the sandbox can't start in a session that requires it, such as a session with `failIfUnavailable` on. This value requires Agent SDK v0.3.314 or later. The text in the result's `errors` array can end with `Set sandbox.failIfUnavailable=false to allow unsandboxed execution.` As the message says, that change allows execution without the sandbox.